**Q: If we let people log in themselves in Claude Desktop on 3P instead of handing out a key, what do they actually see, and who gets the bill?**

That approach is Claude Console sign-in. It applies when `inferenceProvider` is `anthropic` and you have configured neither a static API key nor a credential helper. On first launch each user sees **Sign in with Claude Console**. The app opens the browser, the user signs in, and the user then selects a Claude Console (API) organization.

Usage is billed to whichever Console organization the user selected. Because each person makes that selection during sign-in, tell your users which organization to pick if they have more than one available.